# Exercise set: predict the Plugins API response

The Plugins API manages plugins for Claude Enterprise organizations. Its `GET` endpoints take an optional `organization_id` query parameter, which names a linked organization under the same parent organization. Decide the outcome of each case before reading the answers.

1. A script passes a team nickname, `organization_id=west-office`.
2. A `read:plugins` key created in organization A passes the UUID of organization B, which shares A's parent.
3. A `read:org_audit` key created for all linked organizations passes the ID of an organization that belongs to a different parent.
4. The Compliance API is off. A key has an organization of its own, carries only `read:compliance_org_data`, and lists plugins.
5. The Compliance API is off, and the key has no organization of its own.
6. A key created in organization A omits `organization_id`.
7. A pipeline wants to upload a plugin into organization B by adding `organization_id` to its `POST`.

## Answers

1. `400`. Only the organization UUID from claude.ai's settings, or its `org_`-prefixed form, is a valid value.
2. `404`. A key that cannot read linked organizations receives this status when it names any organization other than its own.
3. `404`. The organization is outside the key's parent. An organization to which the API is unavailable produces the same status.
4. `400`. With the Compliance API off, this status applies to a key that has `read:compliance_org_data` but neither `read:plugins` nor `read:org_audit`.
5. `404`, on every request.
6. The request reads organization A, where the key was created. Omitting the parameter is not an option for a key without its own organization, which must send it each time.
7. This approach is unavailable, because writes do not accept `organization_id`.